### Will running agent sessions be grandfathered in?

*I get that EFS might block new Claude Managed Agents sessions. But we have long conversations already in progress, and surely those carry on as normal?*

They don't. Turning on Enterprise Frontier Safeguards (EFS) for a Claude Platform workspace affects Claude Managed Agents in both ways. The workspace refuses new sessions, and the sessions that already exist there stop accepting new messages.

A conversation in progress therefore can't be continued in that workspace after the switch. If you intend to enable EFS on an existing workspace, look for sessions that still need input and finish that work first.

New Managed Agents sessions are one example of what an EFS workspace refuses, and other features are refused too, so check each feature that your product relies on before you turn EFS on.